**Can't find the switch. Where in the Claude Console does a Claude Platform on AWS user enable the Compliance API?**

Open the Compliance page at platform.claude.com/data-controls/compliance and use the toggle labeled **Compliance API**. Your IAM principal needs the `aws-external-anthropic:UpdateComplianceSettings` action on `Resource: "*"`, which the `AnthropicFullAccess` policy includes.

Once the toggle is on, give it about 1 minute before you send the Activity Feed request (`GET /v1/compliance/activities`) again. The Activity Feed is where Access Transparency delivers `anthropic_access` events, its records of someone at Anthropic viewing your data. If the response is a list, even an empty one, the Compliance API is on.